**What is an MCP Working Group actually for? Is it just a chat room about a topic?**

No. SEP-1302, the Final Standards Track proposal created on 2025-08-05 for Model Context Protocol (MCP) governance, defines a Working Group (WG) by the work it gathers people around. Its goal is to facilitate community collaboration on one of three things: a specific SEP (an MCP proposal, like SEP-1302 itself), a themed series of SEPs, or an officially endorsed Project. Discussion and knowledge-sharing about problems belong to the other group type, the Interest Group.

SEP-1302 is kept as a historical record of the design as accepted, so changes made after finalization aren't reflected in it; the current MCP specification and its changelog hold the authoritative requirements.